# Decision guide: which Claude Enterprise reporting tool answers your usage question?

**"How is the organization doing overall?"** Open the Analytics page from the user menu (claude.ai/analytics). It is the quickest read available: weekly active users, seat utilization, top connectors, total spend (month-, quarter- and year-to-date), spend by model, and a leaderboard of the top 10 users by spend. Chat, Claude Code, Cowork and Claude Design each have their own view.

**"I have one specific question."** Use Analytics chat. Type something like "what's our seat utilization rate" and Claude replies with a chart and a short written summary, and you can follow up to drill in. It looks at the last 30 days unless you name another range, and its data refreshes daily.

**"I need a detailed file, once."** On the Overview tab of Analytics, find "How much is Claude costing?" and click "Export spend report". The CSV is per user and per model, for MTD, last month, last 90 days, or a custom range reaching at most 90 days back.

**"I need spend by cost code."** Spend by project (beta) lets eligible organizations add project tags, such as a WBS code, and view spend by tag under Organization settings > Usage > Spend by project. Tags work only inside projects, not every Claude product is covered, all users in the organization can see tag names and values, and amounts may not match the invoice.

**"A program needs the data."** The Claude Enterprise Analytics API ranks users by tokens or dollars and reports usage and cost trends by product, model, RBAC (role-based access control) group, context window, region, or service tier (standard vs. fast). One request spans at most 31 days and must start within the last 365 days, no earlier than January 1, 2026.